**Pixeltable: A Plugin for Multimodal AI Applications**

The Claude marketplace on claude.com lists a plugin named Pixeltable. Its purpose is to help users build multimodal AI applications, meaning applications that handle more than one kind of data, and it does so through Pixeltable's declarative table framework.

The plugin's listing explains the framework by contrast with a familiar arrangement. A developer might otherwise stitch together LangChain, pandas, and vector databases. According to the listing, Pixeltable replaces that assembly with a single unified system, and in that system the act of inserting a row automatically triggers the entire computed-column pipeline. A computed column is a column whose values the system calculates, so on the listing's account a new row is enough to set the calculations running.

The guidance that the plugin gives follows the parts of this framework. It covers six areas:

1. Tables
2. Computed columns
3. Embedding indexes
4. User-defined functions, abbreviated UDFs
5. Tool-calling agents
6. Integrations with AI providers

The last area spans 25+ AI providers. The listing names eight of them: OpenAI, Anthropic, Gemini, Groq, Bedrock, Together, Fireworks, and Ollama. These eight are given as members of the larger group, so they are examples and do not form the complete set.